The Web Expert skill, the part of the Nimble plugin that handles immediate data retrieval for Claude, runs web searches across eight focus modes. The modes are general, coding, news, academic, shopping, social, geo and location. Geo and location count as two separate modes in that list of eight. Nimble is a web data toolkit available in the Claude marketplace.